A comic-script formatting tool is pinned to `claude-opus-4-5-20251101`, and its maintainer fears that letting studios pay from their own Claude organizations will force a model change.

That model is supported by Linked billing, which is in beta on the Claude API and bills requests to a customer's organization after the customer approves the developer's OAuth app. The full list:

- **Opus:** `claude-opus-4-5-20251101`, `claude-opus-4-6`, `claude-opus-4-7`, `claude-opus-4-8`, `claude-opus-5`, `claude-opus-5-5`, `claude-opus-5-6`
- **Sonnet:** `claude-sonnet-4-6`, `claude-sonnet-5`, `claude-sonnet-5-5`, `claude-sonnet-5-6`
- **Haiku:** `claude-haiku-4-5-20251001`, `claude-haiku-5-5`
- **Fable:** `claude-fable-5`, `claude-fable-5-1`, `claude-fable-5-2`
- **Mythos:** `claude-mythos-preview`, `claude-mythos-5`, `claude-mythos-5-1`, `claude-mythos-5-2`

The maintainer can keep the pin, or move to any other ID above. Requests that send `billing_policy` need the beta header `user-profiles-billing-2026-10-01`.